**Now that a client takes one credential, how do I get a proxy token and an Anthropic key onto the same request in C#, Go or Java?**

Set headers by hand. For the SDKs on API version `2026-10-21`: in C# v13, keep `AuthToken` and add `X-Api-Key` through `ExtraHeaders`. In Go v2, keep `option.WithAuthToken` and add the key with `option.WithHeader`. In Java v3, put both headers on the builder.

```go
client := anthropic.NewClient(
	option.WithAuthToken(gatewayToken),
	option.WithHeader("X-Api-Key", apiKey),
)
```

```java
AnthropicClient client = AnthropicOkHttpClient.builder()
    .putHeader("Authorization", "Bearer " + gatewayToken)
    .putHeader("X-Api-Key", apiKey)
    .build();
```

Have the gateway strip its `Authorization` header before forwarding, because the Claude API expects one credential for each request.